**Q: Weird one. I turned on agent teams in Claude Code last week, and today a team appeared on a task where I never requested one. Is that a bug?**

That is expected behavior. Enabling the experimental agent teams feature with `CLAUDE_CODE_EXPERIMENTAL_AGENT_TEAMS=1` changes ordinary delegation too. Claude may give a subagent a name on its own initiative, and while agent teams are enabled, any subagent that Claude names launches as a teammate. A team can therefore form even though your prompt never mentioned one. This happens in interactive sessions. In non-interactive mode with the `-p` flag, including Agent SDK sessions, a named subagent runs as an ordinary subagent.